**Q: Where do the ZDR terms get accepted for end customers on Claude Platform on AWS? Same place for Google Cloud?**

In the Verification Portal. To offer zero data retention (ZDR) to your end customers on Claude Platform on AWS, you accept the **Platform Zero Data Retention terms** there. Claude Models on Google Cloud (Anthropic managed) works the same way: same terms, same portal. There are per-platform instructions for opening the portal, so follow the ones for the platform you use.

Check which Google Cloud offering you have, because this answer covers the Anthropic managed one. On Claude Models on Google Cloud (Google managed), the ZDR point to watch comes at linking time: learn how to keep ZDR off a project before linking one for end customers who aren't eligible.